**How can I see what a server tool actually did during a Claude API request, and is there anything I have to do about it?**

Read the `server_tool_use` blocks in the response. For server tools, the ones Anthropic runs such as `web_search` and `code_execution`, these blocks show what ran and what came back. In the common case execution is already complete when you see them, so your application's job is to enable the tool and read the final answer.

Plan for two main exceptions. One is a paused loop, signalled by the stop reason `pause_turn`, which means that the work isn't complete. The other is a turn in which Claude also calls a client tool, one that your own application runs.